Users of a bedtime story app stare at a blank screen until Claude has finished the whole tale. The developer wants her Python backend to receive the response in pieces as it arrives.

The Anthropic Python SDK supports streaming over Server-Sent Events (SSE). Passing `stream=True` to `client.messages.create` returns events to iterate over, each with a `type`:

```python
from anthropic import Anthropic

client = Anthropic()

stream = client.messages.create(
    max_tokens=1024,
    messages=[{"role": "user", "content": "Tell a bedtime story"}],
    model="claude-opus-5-6",
    stream=True,
)
for event in stream:
    print(event.type)
```

If her backend is asynchronous, the `AsyncAnthropic` client offers the same interface. The call becomes `stream = await client.messages.create(..., stream=True)`, and the loop becomes `async for event in stream`.